**Pre-flight checklist: first App Attest build on a device**

Work through this list before expecting an iOS or macOS app to authenticate to the Claude API with App Attest, the method that lets genuine installations call Claude without a shipped API key.

**Toolchain**
- The project uses the Claude for Foundation Models Swift package from github.com/anthropics/ClaudeForFoundationModels. It is a beta that requires the OS 27 betas, and its APIs might change before the beta ends.
- The test hardware is a physical device with a Secure Enclave. Neither the Simulator nor hardware lacking a Secure Enclave can perform App Attest. For Simulator work, authenticate with an API key.

**Access**
- The Apple Developer Team ID is at hand.
- The person registering the app has the admin role in the Claude Console organization.

**Xcode**
- The app target has the **App Attest** capability, added under **Signing & Capabilities**.

**Claude Console**
- An app integration, which is the app's registration, has been made with **Create app integration** at `platform.claude.com/keys/app-integrations`.
- The form was given a name, the Team ID, and between one and 32 bundle IDs.
- The choice in the **Workspace** dropdown is the workspace that should be billed. An integration belongs to a single workspace, and the choice cannot be edited afterward.
- Anthropic Human Review is not turned off in that workspace. App Attest does not work where it is off.

**App code**
- The client ID, a value beginning with `clid_`, has been copied from the integration's **Overview** tab.
- The app passes that value to `.appAttest(clientID:)`.